**Worked example: a rates analyst's sequence of three commands**

Suppose an analyst wants a view of interest rates, some curve trade ideas and a look at option volatility. She uses the LSEG Financial Analytics Plugin from Anthropic's anthropics/financial-services repository. The plugin bundles LSEG's financial analytics MCP (Model Context Protocol) tools into 8 high-level workflows, and each command orchestrates 4-5 tools, so she avoids calling them individually.

She starts with the broad picture:

```
/macro-rates
```

The result is a macro and rates dashboard with economic indicators, yield curves and swap spreads. The plugin's `macro-rates-monitor` skill holds domain knowledge on macro indicators, yield curve shapes, real rates and financial conditions.

Next she narrows the view to swaps:

```
/analyze-swap-curve
```

This command analyzes the swap curve with government and inflation overlays to surface curve trade ideas. Swap curve construction, curve trades and real rate analysis are covered by `swap-curve-strategy`.

Her last step concerns options:

```
/analyze-option-vol
```

It analyzes volatility using the vol surface, the Greeks (option price sensitivities) and an implied vs realized comparison. The `option-vol-analysis` skill spans vol surface interpretation, the SABR model, Greeks and implied vs realized vol.

Throughout, the plugin connects to the LFA MCP Server. Among its offerings are interest rate, credit, inflation and FX forward curves, interest rate swap pricing, option valuation with full Greeks, and implied volatility surfaces for FX and equity. It also values bonds and bond futures and supplies FX spot and forward rates.